**Q: Quick rundown for RTMS on plain Zoom Meetings: events, ID, app type?**

From the RTMS webhooks reference in the partner-built Zoom plugin (anthropics/knowledge-work-plugins), Zoom Meetings uses the following:

| Item | Value |
|---|---|
| Start event | `meeting.rtms_started` |
| Stop event | `meeting.rtms_stopped` |
| Payload ID | `meeting_uuid` |
| App type | General App |

Zoom sends the start event to your webhook when the meeting's RTMS stream is ready and the stop event when the stream ends. The payload ID `meeting_uuid` is the meeting's unique identifier and is needed for the signature. The General App is the Zoom Marketplace app type that uses OAuth credentials.